**Picking up after a process restart in the Claude Agent SDK**

Your process stopped and started again, and you want the agent to carry on with its last conversation, but you never stored a session ID. The Claude Agent SDK covers this case: it can look in the directory, find the most recent session (the saved conversation history), and resume it. Python code requests this with `continue_conversation=True`. TypeScript code requests it with `continue: true`:

```typescript
import { query } from "@anthropic-ai/claude-agent-sdk";

for await (const message of query({
  prompt: "Now refactor it to use JWT",
  options: { continue: true }
})) {
  if (message.type === "result" && message.subtype === "success") {
    console.log(message.result);
  }
}
```